**Q: I spotted `tls handshake failed` in the MCP tunnel proxy log. Should I be worried?**

That depends on how often it appears. For an MCP tunnel in Claude Enterprise, one such line during a reconnect is expected. If it repeats for each request, Anthropic is rejecting the proxy's certificate, and you should check all four of these causes:

* The certificate authority (CA) isn't active on the tunnel.
* The route name contains an underscore, which a wildcard certificate doesn't cover.
* The server certificate has expired.
* You supply your own certificate, and it misses a requirement.

For the first cause, print the CA fingerprint and compare it with **Certificates** on the tunnel's page in claude.ai.